Cases where the Claude API restrictions on limited sandboxes matter include three that are worth checking in any Claude Managed Agents (beta) project with `limited` networking cloud sandboxes:

- Sandbox code uses a key or token from another Claude organization.
- Sandbox code redeems a fallback credit.
- A self-hosted worker runs inside the sandbox.

The restrictions apply when `allowed_hosts` lets the sandbox's code reach `api.anthropic.com` and that code calls the Claude API. The three cases are examples, not the full list.